Between the workers of a street-festival scheduling app sits a job queue that accepts only strings. A separate page renderer expects plain dictionaries. Claude's reply has to reach both, and what the developer holds is a typed message object.

Responses from the Anthropic Python SDK are Pydantic models (typed Python data objects), and they come with a helper method for each of these formats.

```python
from anthropic import Anthropic

client = Anthropic()

message = client.messages.create(
    max_tokens=1024,
    messages=[{"role": "user", "content": "Order these three acts for Saturday."}],
    model="claude-opus-5-6",
)

json_str = message.to_json()  # for the queue
data = message.to_dict()  # for the renderer
```

`message.to_json()` serializes the response into a JSON string, which the queue can carry. `message.to_dict()` turns the same response into a Python dictionary for the renderer. Neither path needs hand-written conversion code.